**Q: A scheduled callback in Zoom Contact Center uses `entryId` just like chat does, right?**

It doesn't, according to the `build-zoom-contact-center-app` skill in the partner-built Zoom plugin of the anthropics/knowledge-work-plugins repository. The second step of that skill's common lifecycle is to build a channel item, and the identifier depends on the flow:

- `entryId` is used for chat, video and ZVA.
- `apiKey` is used for scheduled callback and campaign flows.

A scheduled callback therefore takes `apiKey`, as a campaign flow does, while a chat or video channel item takes `entryId`. The skill places this step after initializing the platform context and before getting the service or client instance.